An environment that already produces Google Application Default Credentials can reuse those JSON files with Claude Desktop on 3P and Google Cloud's Agent Platform (formerly Vertex AI). Both an `external_account` Workforce Identity Federation configuration and the `authorized_user` file from `gcloud auth application-default login` qualify. With `external_account`, other tooling on the device has to get the identity provider's token and write it where the configuration expects, a step Claude Desktop never performs. Its `credential_source` can be `file` or `url` but not `executable`. The file's path goes in `inferenceVertexCredentialsFile`.